Warehouse scanners feed damage reports into a backend written in Rust, and its maintainer wants Claude to sort them by severity using the company's AWS account. He needs to know which crates to add before writing the first call.

The Anthropic Rust SDK supports Amazon Bedrock through its `bedrock` feature. Two commands set up the project: the first adds the `anthropic` crate with that feature turned on, and the second adds `tokio` with the `macros` and `rt-multi-thread` features.

```bash
cargo add anthropic --features bedrock
cargo add tokio --features macros,rt-multi-thread
```

One extra step depends on the model. The Rust SDK has no version from before API version `2026-10-21`, which Claude models numbered 4.6 or lower don't support on Bedrock's `bedrock-runtime` endpoint. To call one of those models, he sets the client's `anthropic-version` header to `bedrock-2023-05-31`.